Can you select a particular release of Anthropic's pre-built Excel skill, or is that choice limited to skills you uploaded? In Claude Managed Agents (beta), both kinds allow it. Any entry in an agent's `skills` array, whether its `type` is `"anthropic"` or `"custom"`, can name a specific version number or `"latest"`, and an entry that says nothing gets `"latest"`. The optional field carrying this choice is `version`.

```python
skills=[
    {"type": "anthropic", "skill_id": "xlsx", "version": "latest"},
    {"type": "custom", "skill_id": "skill_abc123"},
]
```